`python:3.13-slim` is the image behind `hello-mcp`, the sample MCP server service in the MCP tunnels quickstart for Claude Platform. MCP tunnels, currently in research preview, let Claude call a private MCP server. The service sets `working_dir` to `/app` and mounts the Python script `hello_server.py` from the host into that directory as read-only. Its command installs the `mcp` package quietly with pip and then runs the script.

```yaml
  hello-mcp:
    image: python:3.13-slim
    working_dir: /app
    volumes:
      - ./hello_server.py:/app/hello_server.py:ro
    command: sh -c "pip install --quiet mcp && python hello_server.py"
    restart: unless-stopped
```